Five clinics' worth of rows fill the activity sheet of a physiotherapy group's audit export, but the plugins sheet has rows for only three. The developer suspects a bug in her loop, since the same credential serves both sheets.

Her Enterprise Admin API key holds `read:org_audit`, the read-only audit scope, and it is a key that reaches all linked organizations under the group's Claude Enterprise parent organization. Such a key treats the two APIs differently. It can read the Compliance API of every linked organization, which explains the five clinics on the activity sheet. Its Plugins API reads extend only to linked organizations that have access to the Plugins API, so she should check whether the two missing clinics have that access.

A replacement key would behave differently: a new `read:org_audit` key reaches only the organization it is created in.